**Order of Work for an Agent Deployment: A Sequence**

Anthropic's "Zero Trust for AI Agents" guide arranges agent implementation as a phased, repeatable workflow resting on its security architecture. This sequence follows the first four phases.

**Before building (Phase 1, Identify requirements).** The organization defines three things: the regulatory requirements it has to meet, the operational goals it wants to accomplish and the constraints it is under. Stakeholders from security, legal, compliance and the business are brought into agreement at this point.

**Next (Phase 2, Manage supply chain risks).** Component integrity must be verified and validated as tamper-free. Two of this phase's practices reduce how much a team has to defend and repair.

The first is a redundancy audit of the dependency tree. The guide observes that most large codebases accumulate several libraries for one job, with HTTP clients and JSON parsers as its examples, and that each extra library widens the attack surface without adding function. It suggests pointing a frontier model at the lockfile and asking which dependencies overlap and what a migration would involve, an exercise it says typically takes one hour.

The second is reachability analysis, which evaluates whether vulnerable code can be reached, so that remediation narrows to the smallest set that matters. Continuous delivery pipelines that run regression tests on updates complete the practice, allowing quick patch deployment with confidence that nothing has broken.

**Then (Phase 3, Define agent boundaries).** The team specifies what each agent is allowed to do, when it escalates to a human for approval, and the resulting blast radius, the damage possible should anything go wrong.

**After that (Phase 4, Defend against prompt injection).** The information presented to agents is controlled and cleaned.